A malware-analysis workbench holds conversations that stay open for days. Its developer wants to upgrade these sessions from Claude Mythos 5.1 to Claude Mythos 5.2 mid-investigation, with a rollback switch, and wonders whether the model's earlier reasoning survives either move.

That reasoning lives in thinking blocks, and on the Messages API compatibility runs one way. Claude Mythos 5.2 reads Claude Mythos 5.1's thinking blocks, so a conversation that moves from `claude-mythos-5-1` to `claude-mythos-5-2` keeps its earlier reasoning.

The rollback behaves differently. Claude Mythos 5.1 can't read Claude Mythos 5.2's blocks. The API drops them and the request succeeds, so no error marks the loss. A session that is rolled back continues on Claude Mythos 5.1 without the reasoning that Claude Mythos 5.2 produced. In both directions, keep passing `thinking` blocks back unchanged on every turn.